**Q: My firm runs on SS&C Black Diamond. What would I actually get from hooking it up to Claude?**

A: Claude for Financial Advisors, Anthropic's suite of connectors and workflow skills for advisors, includes an SS&C Black Diamond connector. A connector gives Claude access to an outside system, and this one brings in portfolio, performance, holdings and rebalancing data. With that data available in Claude, an advisor can review their book, spot clients who are out of tolerance, and surface tax loss harvesting opportunities. The connector also lets advisors generate client reports, tasks and rebalance sessions, and those are generated with the advisor's approval.